**Q: We retried a couple of calls in the middle of a resumed turn. Retries of the same turn are free, aren't they?**

No. Under Resumable Messages, which is in beta, the API bills every request of the turn that it serves, and retries are included. The unit of billing is the request. A turn made of a first request, two resuming requests (the calls that continue the turn) and one retry produces four billed requests if the API serves all four.

To price those requests, use the rates of the model that you called, as listed in Claude's model pricing. If you reach Claude through a cloud platform, look at cloud platform pricing for that platform.